Whether Claude executes a rollback step or only writes it out for a person to run is decided by an admin. A team that wants to control what Claude is allowed to change during an incident does so through the access and permissions granted in the on-call channel's tool connections. Those admin-set permissions define what Claude Tag can do in each tool connected to the channel.